**Resumable Messages refusal handling: the 14 model IDs**

Resumable Messages refusal and fallback handling (beta) supports 14 Claude models:

- Opus: `claude-opus-4-8`, `claude-opus-5`, `claude-opus-5-5`, `claude-opus-5-6`
- Sonnet: `claude-sonnet-5`, `claude-sonnet-5-5`, `claude-sonnet-5-6`
- Haiku: `claude-haiku-5-5`
- Fable: `claude-fable-5`, `claude-fable-5-1`, `claude-fable-5-2`
- Mythos: `claude-mythos-5`, `claude-mythos-5-1`, `claude-mythos-5-2`

The model chosen for a retry after a refusal must also be one that a fallback credit retry allows.